The prospect-intake skill in Anthropic's Claude for Financial Advisors plugin offers an upload path for advisors who would rather supply a prospect's files in the chat. It accepts PDF, CSV or screenshot files, as well as pasted text. On this path Claude is told to wait until the files actually arrive and not to proceed on a promise of files to come. It must also never invent holdings to fill a gap while it waits.